A subscription that is no longer active, or a company proxy sitting between your machine and the API, can each stop Claude Code from working after a sign-in. Subscribers on Pro, Max, or Ultra check the status of their Claude plan at claude.ai/settings. People on a corporate network look at how their proxy is configured, since such proxies can disrupt API traffic. The message that points to these two checks is `API Error: 403 Request not allowed`, shown after login.